**`DefaultHttpxClient`, `DefaultAsyncHttpxClient`, `to_dict` and `to_json`**

`DefaultHttpxClient` and `DefaultAsyncHttpxClient` were added to the Anthropic Python SDK in version 0.24.0 on 2024-04-09. That release also put the `to_dict` and `to_json` helper methods on the SDK's models, meaning its data objects. Five days earlier, version 0.22.0 (2024-04-04) had increased the default HTTP `max_connections` to 1000 and `max_keepalive_connections` to 100.